**Do I add a "please continue" user message after `pause_turn`? I'm on the Python SDK with web search.**

None is needed. `pause_turn` means the Claude API paused its server-side tool loop on a long turn. Send the original user message followed by the paused content as an assistant message, using the same tools:

```python
client = anthropic.Anthropic()
tools = [{"type": "web_search_20250305", "name": "web_search", "max_uses": 10}]
user_message = {"role": "user", "content": "Search for recent quantum computing breakthroughs"}

response = client.messages.create(
    model="claude-opus-5-6",
    max_tokens=4096,
    messages=[user_message],
    tools=tools,
)

if response.stop_reason == "pause_turn":
    messages = [user_message, {"role": "assistant", "content": response.content}]
    continuation = client.messages.create(
        model="claude-opus-5-6",
        max_tokens=4096,
        messages=messages,
        tools=tools,
    )
```

The continuation may pause as well, so check its `stop_reason` too. If the request enables the Resumable Messages beta, continue with the resumption token instead.